`client.beta.agents.create` is the Ruby SDK method that creates an agent in Claude Managed Agents, under the beta namespace. It returns a reusable, versioned agent object with an `id` and a `version`. The model is written as a Symbol, and the system prompt goes in `system_:`, whose trailing underscore avoids shadowing `Kernel#system`.

```ruby
agent = client.beta.agents.create(
  name: "Coding Assistant",
  model: :"claude-opus-5-6",
  system_: "You are a helpful coding assistant.",
  tools: [
    {
      type: "agent_toolset_20260401",
      default_config: {permission_policy: {type: "auto"}},
      configs: [
        {name: "web_fetch", enabled: false},
        {name: "web_search", enabled: false}
      ]
    }
  ]
)
```